`local-agent-mode-sessions/skills-plugin/` contains the skills that a user created or uploaded in Claude Desktop on third-party (3P). It is part of the application-data directory. In Claude Desktop 20.10192.0 or later, the folder also holds up to 20 earlier versions of each skill, and those versions can include content that the user has since removed.